`{type: "auto"}` is the default tool choice on Claude Fable 5.2 and Claude Mythos 5.2, and `{type: "none"}` is the only other value that these models support. The two remaining forms both force a tool call, and each returns a 400 error:

```text
{type: "any"}
{type: "tool", name: "..."}
```

Claude Fable 5.1 has the same restriction, so code that already runs on that model meets it without changes.